**Annotated handler: the Stop button for an async tool call (Python, Claude API)**

A user presses Stop while a video render runs as an async tool call, one whose results reach Claude over several requests. This application code prepares the block that closes the call. `cancel_render` is the application's own function.

```python
cancel_render(job_id)

stopped = {
    "type": "tool_result",
    "tool_use_id": call_id,
    "content": f"Job {job_id}: {unsent_output} "
               "This tool call was stopped before it finished. Its outcome is unknown.",
    "status": "failed",
}
```

**The first line does the stopping.** A `failed` result merely lets Claude know that the call is over. Without `cancel_render`, the render keeps going.

**The content has a set order:** the identifier, then output not yet sent, then the closing text.

**Placement depends on `messages`.** If a response from Claude follows the call's last result, add `stopped` as a new result. If none follows, `stopped` replaces that last result. A replaced progress update (a later result with `"status": "running"`) must have its output copied into `stopped`, or the output disappears.

**Open tool calls are answered alongside.** Any `tool_use` block in the last response that lacks a result is answered in the same message. A held call to the `wait` tool gets `A result arrived.`

**Sending can be deferred.** If Stop ends work on the whole conversation, save `messages` and make no request, since the result applies whenever the conversation is next sent. If Stop ends only the render, include the result in the next request. A last response with an unanswered server tool call or MCP connector call is handled under the separate rules for requests with server tools.